Claude Sonnet 5.6, with the model ID `claude-sonnet-5-6`, targets well-scoped coding, agent, and enterprise workloads. Anthropic launched it on December 21, 2026. The model charges $2 USD per MTok (million tokens) of input and $10 USD per MTok of output, so an output token costs five times as much as an input token.